A developer customizing slide templates for a bank needs to know what goes where in the lower-left part of a company profile's first page, so that the heading and the numbers don't collide. The fsi-strip-profile skill (investment-banking plugin, Anthropic's anthropics/financial-services repository) shows the order in its example for PptxGenJS, the JavaScript slide library, which measures in inches. The header comes first: a brand-colored accent bar, then a bold 14pt Arial title.

```javascript
slide.addShape(pptx.shapes.RECTANGLE, {
  x: 0.3, y: 3.7, w: 0.08, h: 0.25, fill: { color: 'E31937' }
});
slide.addText('Key Financials & Valuation', {
  x: 0.45, y: 3.7, w: 4.5, h: 0.3, fontSize: 14, bold: true, fontFace: 'Arial'
});
```

The `slide.addTable()` table then goes below the header at `x: 0.45, y: 4.1, w: 4.3, h: 3.0`, which fits the bottom-left quadrant of a 4:3 slide.